**The next step tax-season-organizer suggests**

The tax-season-organizer skill in Anthropic's small-business plugin points to one natural next step once the quarterly estimate or 1099 package is in the accountant's hands with its assumptions stated. That step is "close the month," run as `/close-month`. The skill gives a specific reason for it: `/close-month` "keeps the next estimate running on reconciled numbers instead of the raw register."